**Counting all the input a thread consumed**

Measuring how much a Managed Agents thread read means adding plain input, cache reads, 5-minute cache writes and 1-hour cache writes. One trap awaits: a thread that had no cache activity has no cache-write object at all, and reading attributes from it fails. The object to guard is `usage.cache_creation`, which is None in that case. Using a thread returned by the Python SDK's beta API:

```python
u = thread.usage
total = u.input_tokens + u.cache_read_input_tokens
if u.cache_creation:
    total += u.cache_creation.ephemeral_5m_input_tokens
    total += u.cache_creation.ephemeral_1h_input_tokens
```